**Valves that open too early**

A farm-irrigation agent lets Claude call functions that open and close water valves. Its loop executes any function call the moment one shows up, even when the reply stopped midway.

These functions are client tools, which the application runs itself. On a Claude API request that enables Resumable Messages (beta, header `resumption-2026-10-08`), a turn can pause, even inside a tool call, and a pause is not the signal to act. While the turn is paused, the agent sends each complete `tool_use` block back together with the other complete blocks and attaches no `tool_result`. A call that the pause cut off is incomplete, so it must be neither parsed nor run.

The valves move only when `stop_reason` is `tool_use`. At that point the agent runs the calls from every response of the turn, apart from skipped calls.